In a paint-shop calculator, a Java tool class works out how many litres a wall needs. It has a `public` getter, `getArea()`, that multiplies width by height for the app's own use. The getter shows up among the tool's parameters, although the value is computed and should never be an input.

The Anthropic Java SDK derives a tool's JSON schema, the description of its parameters, from the class passed to `addTool()` on the beta `MessageCreateParams` builder. Annotating a `public` field or getter method with `@JsonIgnore` excludes it from that schema:

```java
@JsonClassDescription("Estimate the paint needed for a wall")
static class EstimatePaint {

    public double width;

    public double height;

    @JsonIgnore
    public double getArea() {
        return width * height;
    }
}
```

The method stays `public` for the rest of the calculator, while the tool's parameters are `width` and `height`.